**Q: I put a classifier in my rule's `if`. When it gives no answer, Claude Approvals just falls back to the rule's verdict, as it does for overrides, correct?**

No, that fallback belongs to overrides. In `.claude/approvals.yml`, when an override's `if` reads a classifier whose run ended with no answer, Approvals stops there and applies the rule's own verdict. In a rule's own `if`, a comparison with no answer fails the **Claude Approvals** check, whoever approves, unless another part of the condition settles it.

```yaml
  - purpose: "A lower-risk change takes one person."
    paths: ["src/**"]
    if: "repo/change_risk <= medium"
    verdict: { claude: comments, seats: 1 }
```

If `repo/change_risk` gives no answer here, the check fails, and additional approvals don't change that.